**Q: Am I right that the initiating-coverage template isn't capped at three arguments in the investment thesis?**

Correct. The Equity Research Initiation Report Template, part of the initiating-coverage skill in Anthropic's anthropics/financial-services repository, organizes the investment thesis into pillars, each a titled argument. It lays out three with example titles: "Large and Growing TAM" for Thesis Pillar 1, "Differentiated Technology/Product" for Thesis Pillar 2 and "Strong Execution and Management" for Thesis Pillar 3. After those it includes the instruction "Add 2-3 more pillars as needed". The three titles are introduced with "e.g.", so they illustrate the kind of heading to write and are not fixed wording.